**We use Claude Platform on AWS. Do I test a telemetry destination with the same bearer-token call to api.anthropic.com?**

On Claude Platform on AWS, both the host and the authentication differ. The request goes to a regional `aws-external-anthropic` host, is signed with AWS SigV4 using your AWS credentials, and carries a session token and a workspace ID as headers:

```bash
curl https://aws-external-anthropic.$AWS_REGION.api.aws/v1/organizations/telemetry_destinations/$DESTINATION_ID/test \
    -X POST \
    -H 'anthropic-version: 2026-10-21' \
    --aws-sigv4 "aws:amz:$AWS_REGION:aws-external-anthropic" \
    --user "$AWS_ACCESS_KEY_ID:$AWS_SECRET_ACCESS_KEY" \
    -H "x-amz-security-token: $AWS_SESSION_TOKEN" \
    -H "anthropic-workspace-id: $ANTHROPIC_AWS_WORKSPACE_ID"
```

`DESTINATION_ID` is the destination's ID, starting with `tdst_`. The call sends one test span to that destination, and `result.type` in the response tells you whether it was a `success` or a `failure`.